**So I pushed a change to our self-hosted Agent Proxy's Deployment, the rollout has been hanging for a while, and one pod now says `CrashLoopBackOff`. Where do I even start looking?**

Start with that pod's log. When a self-hosted Agent Proxy rollout in Kubernetes keeps waiting, or a pod shows `CrashLoopBackOff`, the affected pod's log is where you read the reason, and a refused key is one example of what it can report. Running `kubectl get pods` in the proxy's namespace lists the pods so you can pick out the right one. While the rollout is unfinished, a passing check may have come from an old pod that still has its earlier settings, so wait for the rollout to finish before you check the proxy.